Kofi, a junior developer at a travel startup, is asked to refresh the credential for one of three tunnels. His notes list each tunnel by nickname ("staging", "bookings", "reports"), and he does not know how to tell the Claude API which one he means.

The Rotate Tunnel Token endpoint of the Tunnels API identifies the tunnel in the URL. It takes a single path parameter, `tunnel_id`, a string holding the tunnel's ID in the form `tnl_...`:

```
POST /v1/tunnels/{tunnel_id}/rotate_token
```

Kofi replaces `{tunnel_id}` with the `tnl_...` ID of the bookings tunnel, and the call returns a fresh connector token for that tunnel. He includes the `anthropic-beta: mcp-tunnels-2026-06-22` header, because the Tunnels API is in research preview and may change without a deprecation period.